**Benefits of structured wrapping in Agent Skills**

Structured wrapping, in which a dedicated Agent Skills activation tool encloses skill content in tags such as `<skill_content>`, has three practical benefits. First, the model can clearly tell skill instructions apart from other conversation content. Second, the harness (the agent software around the model) can identify skill content during context compaction, when older messages are truncated or summarized. Third, bundled resources such as scripts and reference files are surfaced to the model without being eagerly loaded.